Step 2 of Anthropic's `k12-check-for-understanding` skill is titled Ground in the standard. When the Learning Commons Knowledge Graph is connected, the step tells Claude to follow `references/learning-commons-kg.md` and to call the Knowledge Graph tools before designing anything. The skill treats not calling them while connected as a critical failure. Whether they are connected is determined earlier, in Step 0, by looking for tools such as `find_standard_statement`.